**Q: Scheduled job in Claude Managed Agents: how does it reach the agent?**

A scheduled deployment starts a session directly and does not go through the event inbox, according to William Hu's guide "Building always-on agents" (November 13, 2026). A session is the transcript of messages and tool calls in which the agent's run takes place. The event inbox is a durable list of events from which a worker starts runs. In a custom build, every run starts with an event from that inbox, including runs triggered by a timer. With Claude Managed Agents, schedules are built in while the inbox is a part the developer builds, and scheduled deployments bypass it.